`accepted_risk`, labeled Accepted risk, is one value that `status` can hold in an `org_security_control_attestation_updated` activity from Anthropic's Compliance API Activity Feed. It says two things: the security control (a recommended setting or practice) is not in place, and the organization accepts the risk. The `status` field carries the value of the attestation, a person's recorded statement about the control.

```json
{
  "control": "directory_sync_enabled",
  "status": "accepted_risk"
}
```